**My Claude calls in Ruby pass `messages: [{role: "user", content: "..."}]`. Since the gem ships Sorbet types, that's already typesafe, isn't it?**

It works, but plain hashes are not typesafe. The Anthropic Ruby SDK includes comprehensive RBI definitions (the type files that Sorbet reads), and typesafe parameters come from its classes. You can swap each message hash for `Anthropic::MessageParam`, or build the whole request as `Anthropic::MessageCreateParams` and splat it:

```ruby
anthropic = Anthropic::Client.new
params = Anthropic::MessageCreateParams.new(
  max_tokens: 1024,
  messages: [Anthropic::MessageParam.new(role: "user", content: "Hello, Claude")],
  model: Anthropic::Model::CLAUDE_OPUS_5_6
)
anthropic.messages.create(**params)
```

The `MessageParam` object can equally go straight into the `messages:` argument of `anthropic.messages.create`. All of these forms are equivalent requests.